**We've hooked our warehouse up to Claude. Does that change how the Data Analyst plugin's `/write-query` figures out our tables?**

It does. When a data warehouse MCP server (the connection that lets Claude reach your warehouse) is connected, the `/write-query` skill in Anthropic's Data Analyst plugin adds a schema discovery step before the query is written. The skill tells Claude to do four things there. It searches for tables relevant to your description. It inspects column names, types and relationships. It checks for partitioning or clustering keys that affect performance. Finally, it looks for pre-built views or materialized views that might simplify the query. The step applies only when such a server is connected.